Halfway through a spring rush, a landscaping company's quote writer starts failing. The owner raised the app's monthly allowance an hour ago, yet every request still comes back with `linked_organization_spend_limit_reached`.

Under Linked billing, the beta Claude Platform feature in which a customer's Claude organization pays for an app's usage, this one error has three possible causes. The customer may have reached their spend cap for the app. The organization may have reached its **Monthly spend limit**, which covers all of its usage. Or it may lack credit that can pay. The error doesn't say which applies.

Raising the app's cap addresses only the first cause. Because the app can't tell them apart, its message should ask the customer to check all three: their cap for the app, their organization's **Monthly spend limit**, and their credit.